Mobbin is a platform for finding design references in UI (user interface) and UX (user experience) work. Its references cover three kinds of product: mobile apps, web apps and websites. Mobbin has a listing in the Claude marketplace, whose short description reads "Find UI & UX design references". That listing describes Mobbin as "the industry standard in UI & UX design references", which is the listing's own characterization of the platform.